**Q: How does morning-plant-pulse count data problems, and what happens when an exception shows no effect on customer commitments?**

In the morning-plant-pulse skill of the Claude for Manufacturing plugin, the numbered table of data problems comes from `numbered` in the `data_problems` key of `pulse_model.json`, and its total is `count`. The `checked_nothing_wrong` block is separate, and it is never numbered or counted.

The `exceptions` key holds items of four kinds: late job, machine down, quality hold and one-sided contradicted. When an item's `commitment_impact` is null, the skill tells Claude to trace it through `sales_order`. When `so_link` is false, the skill tells Claude to say once, with the count, "commitment impact not traceable: no work order to sales order link in the ERP".